Marcus, a reliability engineer, inherited a TDengine IDMP project from a colleague who moved to another site. He needs to find a calculation she set up, get it going again, and then prepare a new one without getting its settings wrong.

In the TDengine IDMP Plugin for Claude, this work belongs to the `idmp-analysis` skill. It handles existing analyses in four ways: listing, searching, reading, and resuming. Marcus can list or search to locate his colleague's analysis, read it to see what it contains, and resume it.

For the new one, `idmp-analysis` prepares analysis create flows, meaning the steps for creating an analysis. The skill comes with checks on four things:

- path
- trigger type
- sub-template
- output attributes

The plugin that packages `idmp-analysis` is listed in the Claude plugin marketplace under the name IDMP Plugin.